**Observability in the Expo connector**

Observability is the Expo connector feature for looking at an app's monitoring data. According to the connector's Claude marketplace listing, it uses Expo Observe to query five kinds of data: errors, metrics, traces, sessions and events. In addition to those Expo Observe queries, the feature lets the agent read Sentry issues.